`inference_data_privacy` is an optional argument of the `anthropic_beta_workspace` resource in the Anthropic Terraform provider (public beta). It sets where the workspace's retained inference data and transcript copies go, and whether Anthropic's human review applies. Using it requires a value in `betas`, the list sent in the `anthropic-beta` header:

```terraform
betas = ["efs-2026-10-01"]
```

Without that value, an apply that sets `inference_data_privacy` fails, and Terraform reads no value for the argument.